`ports` and `methods` are fields of the Claude Tag Activity Feed events `ccr_agent_proxy_rule_created` and `ccr_agent_proxy_rule_updated`. They hold the ports and the methods of the domain entry. `ports` is empty if the entry matches all ports, and `methods` is empty if it matches all methods. Separately, organizations that use a customer-managed encryption key, or couldn't be checked for one, get fields such as `methods` empty whatever the change was. The Claude Tag API is in beta, for Claude Enterprise organizations only.